Naming the bounds in a Claude Cowork prompt means stating the limits of the task outright. Examples include "Only the 3 most recently updated files in this folder," "Only contracts that closed in Q3" and "Don't message anyone — draft only." A stated bound does two jobs. It narrows what Cowork is doing, and it gives the user a clear line for spotting drift, meaning work that has moved past what was asked for.